At month end an accountant needs something to work from, and Claude can assemble it: a plain-English summary that fits on one page, together with a spreadsheet showing each transaction as matched or flagged. The pair is called a close packet. It is prepared work rather than a decision, since the owner and the accountant make the call on any changes to the books. The packet comes from the /close-month skill in the Claude for Small Business plugin.